Visitors to a food truck festival text a number to ask who sells what. The Python backend stores one short description per truck and must report which descriptions back each reply. An organizer's note about the lineup should inform the answer without ever being shown as evidence.

A custom content document with Claude API citations enabled covers both needs. Each description becomes one text block, which is one citable chunk, and the note goes in `context`, which describes the document and will not be cited from. The prompt follows as a text block in the same user message.

```python
client = anthropic.Anthropic()

response = client.messages.create(
    model="claude-opus-5-6",
    max_tokens=1024,
    messages=[{
        "role": "user",
        "content": [
            {
                "type": "document",
                "source": {"type": "content", "content": [
                    {"type": "text", "text": "Truck 1: tacos, north lawn"},
                    {"type": "text", "text": "Truck 2: dumplings, main gate"},
                ]},
                "title": "Vendor lineup",
                "context": "Saturday lineup from the organizers",
                "citations": {"enabled": True},
            },
            {"type": "text", "text": "Where can I get dumplings?"},
        ],
    }],
)
```